**Reference: the working parts of the Claude Code Migration Kit**

The Claude Code Migration Kit, published at anthropics/code-migration-kit-with-claude-code, supports a six-step process for moving a codebase to a new language with Claude Code. Its README lists these entries, among others:

```
prompts/         eight paste-ready prompts (00-feasibility, 00b-judge-setup → 06-post-parity)
templates/       RULEBOOK.md, inventory.tsv, settings.json (+ why each rule exists)
scripts/         dependency mappers (Python, JS/TS, C headers) + queue runner + manifest builder + build daemon
fixtures/        test trees + expected outputs for every script
skill/           a Claude Code skill that walks the six steps
CLAUDE.md        the operating manual Claude Code reads when opened here
```

**Prompts.** There are eight, ready to paste into a session. The sequence opens with 00-feasibility and 00b-judge-setup and closes with 06-post-parity. The judge is the test suite or parity harness that provides the migration's exit condition.

**Templates.** Three files are supplied: RULEBOOK.md, inventory.tsv and settings.json. The directory also explains why each rule exists. The user copies `templates/settings.json` to the target repo's `.claude/settings.json` before prompt 03.

**Scripts.** Dependency mappers cover Python, JS/TS and C headers. Beside them sit a queue runner (`scripts/queue_runner.mjs`), a manifest builder (`scripts/make_manifest.py`) and a build daemon (`scripts/build_daemon.sh`). Every script has test trees and expected outputs in `fixtures/`.

**Guidance for Claude Code itself.** `CLAUDE.md` is the operating manual that Claude Code reads when opened in the kit; the quick start has users copy or `@`-import it into the target repo's `CLAUDE.md`. The `skill/` directory holds a Claude Code skill that walks the six steps, and installing it is optional.